When every device in a targeted group should run Claude Desktop with the same settings, the approach is to ship those settings in a managed profile. The administrator builds the entire configuration in the app itself, exports the result, and pushes it with a device management tool such as Jamf, Intune, or Group Policy; any MDM will do. This arrangement, where the deployed profile holds the organization's full configuration, is Claude Desktop's MDM delivery model.